**Keeping data away from third parties when loading MCP images**

Loading an image from an outside host can expose data or tracking information to third parties. For that reason a Model Context Protocol (MCP) consumer has to confirm that an image URI shares its origin with the server. The fetch must also leave out cookies, `Authorization` headers and client credentials. Both rules are among the precautions that revision 2026-07-28 requires for handling `icons`.